An airline's contact center architect has individual call-outcome labels in place and now needs to manage them as groups. The Zoom Contact Center API offers disposition sets, and the reference in the partner-built Zoom plugin for Claude places them under the dispositions path, in a `sets` segment. GET on `/contact_center/dispositions/sets` lists the sets (`listSets`), and POST to that path creates one (`createSet`). A particular set is addressed as `/contact_center/dispositions/sets/{dispositionSetId}`, where GET retrieves it (`getSet`), PATCH updates it (`updateSet`) and DELETE deletes it (`deleteSet`). The short operation IDs omit the word "disposition," so the architect searching generated client code for set operations should look for names like `createSet`.